A freelance web designer built a tool that lets Claude capture pictures of client sites. Now and then the tool receives an address like "homepage", and the capture code fails deep inside with an unhelpful message. He wants to reject bad input at the door and say why.

In the Anthropic Python SDK, the fix is a check at the top of the `@beta_tool` function (a Python function exposed to Claude as a tool) that raises `ToolError` with a plain string. `is_valid_url` and `capture` are his own helpers.

```py
from anthropic import beta_tool
from anthropic.lib.tools import ToolError

@beta_tool
def take_screenshot(url: str) -> str:
    """Take a screenshot of a URL."""
    if not is_valid_url(url):
        raise ToolError(f"Invalid URL: {url}")
    return capture(url).data
```

The message goes back to the model as the tool's error. A string is enough when words explain the problem; `ToolError` also takes a list of content blocks when an image is needed.